**Reading an inherited access record line by line**

A contractor takes over a marathon organizer's runner-FAQ bot on EKS and finds this JSON in the repository, with no notes attached:

```json
{
  "name": "prod-inference",
  "issuer_id": "fdis_...",
  "match": {
    "subject_prefix": "system:serviceaccount:inference:inference-worker",
    "audience": "https://api.anthropic.com"
  },
  "target": { "type": "service_account", "service_account_id": "svac_..." },
  "workspace_id": "wrkspc_...",
  "oauth_scope": "workspace:developer",
  "token_lifetime_seconds": 3600
}
```

It is a federation rule for Workload Identity Federation (WIF), the way the bot's pod trades its token for Claude API access. `issuer_id` names the registered federation issuer for the cluster, and its prefix is `fdis_`. `match` selects the tokens. `target` says where they lead: an Anthropic service account, identified by an `svac_` ID.

The remaining fields are the rule's `name`, its `workspace_id` (prefix `wrkspc_`), `oauth_scope` and `token_lifetime_seconds`. Here the last two hold the example values `workspace:developer` and 3600.